**One line to remove from the capacity plan**

An operations team drafting a capacity plan for Claude Sonnet 5.6 lists the resources that its current workload relies on, including a commitment made while running Claude Sonnet 4.6. If that commitment is for Priority Tier, it has to come off the list. Claude Sonnet 5.6 has no support for Priority Tier, so the plan for this model must work without it.